**I assumed a resumption token is spent once you send it, so after a failed resume we restart the whole job. Is that necessary?**

It isn't. Under Resumable Messages, a beta feature of the Claude Messages API, the recovery step for a stream that fails on a request that sent a resumption token is to send that request again with the same token.

The token comes from the `message_delta` event of an earlier stream that ended at `max_tokens` or at the server timeout. Hold on to both the token and the resuming request until the resumed stream finishes, so that a retry has what it needs. This step applies to requests that enable the beta and carried a token.